After an invention disclosure is screened, the user is offered a decision tree: order a prior-art search, follow up with the inventor, get specialist review, decline with a thank-you, or take the trade-secret route. Users in a non-lawyer role also meet a non-lawyer gate. The written result is an invention screen memo with a role-based work-product header, saved in the active matter's folder or, when no matter is active, in the practice outputs folder. All of this is specified by the `invention-intake` skill in the ip-legal plugin of Anthropic's claude-for-legal repository.